**We linked a Google Cloud project to the wrong Anthropic organization. Can I unlink it myself, or just link it to the right one as well?**

Neither is possible on your own. With Claude Platform's linked cloud accounts, only Anthropic can unlink an account or move it to a different organization. Adding a second link isn't a workaround, because a cloud account can be linked to just one organization at a time.

The fix is to have Anthropic move the project to the correct organization or unlink it; the guidance titled "Remove access or unlink the account" explains how. These rules hold for AWS accounts and Azure subscriptions too, so confirm which organization should hold an account before you link it in the Verification Portal.